**Which ID goes in the reply?**

*The subagent request I got on my Claude Managed Agents (beta) session stream has an event ID and a `session_thread_id`. Send both back?*

Send only the tool-use ID, since the server routes your reply by it. The field name depends on the reply type: `user.tool_confirmation` (approving or denying a paused call) carries `tool_use_id`, and `user.custom_tool_result` (the output of a tool your client runs) carries `custom_tool_use_id`.

The `session_thread_id` on the incoming request tells you which subagent thread it came from, and you don't send it back. An approval in Python, where `event` is the tool-use event:

```python
confirmation = {
    "type": "user.tool_confirmation",
    "tool_use_id": event.id,
    "result": "allow",
}
client.beta.sessions.events.send(session.id, events=[confirmation])
```